**Decision guide: what to use in place of helpers the Rust SDK lacks**

The Claude API Rust SDK (`anthropic` crate, in beta) leaves out three helpers. Each gap has a replacement.

*Your application lets Claude call tools.* The Rust SDK does not include a tool runner, so write the tool-use loop by hand. To carry the conversation forward, chain `params.add_message(message).add_message(MessageParam::user("..."))`, where `message` is Claude's reply. Skip that append when the reply was cut off in a tool call, and likewise when it came back empty or refused.

*The tools live on an MCP server.* No MCP helpers exist in the crate. You have two choices: use the MCP connector, or take the server's tools and declare them as your own tools.

*A refused request should go to another model.* The Rust SDK has no refusal fallback middleware, so the answer depends on where the code runs. If the platform supports server-side `fallbacks`, use them. If it doesn't, your code has to retry the request on the fallback model.

*You aren't sure whether a method exists.* Check the installed crate. Its source sits under `~/.cargo/registry/src/`, where `api.md` is a full list of methods and `examples/` contains whole programs you can read. Since the SDK is in beta and a minor version bump like 0.1 to 0.2 may alter the interface, repeat that check after upgrading.